# Code review: setup cell from the Claude Cookbook Text to SQL guide

The Python below condenses the setup in "Text to SQL with Claude" (Claude Cookbook, September 23, 2024), which converts natural language questions into SQL. The insert statements are omitted here.

```python
import os
import sqlite3
from anthropic import Anthropic

os.environ["ANTHROPIC_API_KEY"] = "YOUR_ANTHROPIC_API_KEY"
client = Anthropic()
MODEL_NAME = "claude-sonnet-5-5"
DATABASE_PATH = "data/data.db"

if not os.path.exists(DATABASE_PATH):
    with sqlite3.connect(DATABASE_PATH) as conn:
        cursor = conn.cursor()
        cursor.executescript("""
        CREATE TABLE IF NOT EXISTS departments (
            id INTEGER PRIMARY KEY,
            name TEXT NOT NULL,
            location TEXT
        );
        CREATE TABLE IF NOT EXISTS employees (
            id INTEGER PRIMARY KEY,
            name TEXT NOT NULL,
            age INTEGER,
            department_id INTEGER,
            salary REAL,
            hire_date DATE,
            FOREIGN KEY (department_id) REFERENCES departments (id)
        );
        """)
```

**Client construction.** `Anthropic()` receives no key argument. The `ANTHROPIC_API_KEY` assignment comes before it, and the model ID `claude-sonnet-5-5` lives in `MODEL_NAME`.

**Existence check.** The database work sits under `if not os.path.exists(DATABASE_PATH)`. When `data/data.db` is already present, the notebook skips both table creation and population, so a rerun does not insert the sample rows a second time.

**Table definitions.** A single `cursor.executescript` call runs both `CREATE TABLE IF NOT EXISTS` statements. The `departments` table has three columns: id, name and location. The `employees` table has six: id, name, age, department_id, salary and hire_date. In both tables `name` is declared `NOT NULL`. A foreign key links `employees.department_id` to `departments(id)`.

**Omitted inserts.** Inside the same `with` block, the full cell calls `cursor.executemany` once per table. The first call loads 10 fixed departments, such as `(1, "HR", "New York")`. The second loads 200 randomly generated employees, whose `department_id` comes from `random.randint(1, 10)` and therefore always matches an existing department.